Claude's image count limit depends on where the images are sent and on the model. On the Claude API, a request to a model with a 200k-token context window may hold up to 100 images, while a request to any other model may hold up to 600. On claude.ai the cap is counted per message, and it is 20 images.